**Finding a donor from part of a name**

When only a surname such as Williams is at hand, or the goal is to find members of a donor's family, Claude can search the Raiser's Edge NXT database for constituents (donor records) with that name. A partial name is enough to run the search, although giving the donor's complete name makes the lookup more accurate. This is constituent search, one of the capabilities of the Blackbaud connector in Claude.